Some libraries and services have no way to verify ES256, which is the default signature on ID tokens from the Sign in with Claude beta. For them, the change is made in the Claude Console by someone holding the organization's Admin role. That person finds the app on the OAuth apps page (https://platform.claude.com/customers/oauth-apps), opens **Settings**, picks **RS256**, and confirms with **Save changes**. The field being changed is **ID token signing algorithm**.